**I want one Claude Code `PreToolUse` hook to run a policy check and then upload metrics in the background. How do I keep the deny working?**

Decide first, pass the exit code along, then start the background job:

```bash
#!/bin/bash
"$CLAUDE_PROJECT_DIR"/.claude/hooks/policy-check.sh || exit $?
"$CLAUDE_PROJECT_DIR"/.claude/hooks/upload-metrics.sh >/dev/null 2>&1 &
```

The `|| exit $?` part turns the check's exit code into the hook's exit code, so a check that denies with exit 2 still blocks. Leave it out and the hook exits with the last line's code, which is 0. The `>/dev/null 2>&1 &` part backgrounds `upload-metrics.sh` with redirected output, so it doesn't hold the hook's output open.

To test, make `policy-check.sh` exit 2 and trigger a matching tool call, which should be blocked.